A platform architect runs several Claude remote sessions and wants to draw a map of which one messaged which. So far he has searched transcript text for session names. The Compliance API offers a server-recorded field for this. In the response of `GET /v1/compliance/apps/sessions/remote/{claude_remote_session_id}/messages`, an entry whose `delivery` has `type` `session_notice` is a notice from another remote session or from the server.

Two fields describe it. `notice_class` gives the kind of notice, for example `session_message`. `sender_session_id` gives the sending remote session's identifier, which starts with the prefix `cse_`. He can draw an edge from that identifier to the session he is reading. Some notices will have no edge: `sender_session_id` is null when the server recorded no sender, and also when the recorded sender is not a session identifier.